Kenji is building a status board for a sales floor that should light up quickly when Zoom calls change state. His service has no public address to receive incoming requests, and he would prefer not to open one.

The partner-built Zoom plugin for Claude, found in anthropics/knowledge-work-plugins, addresses this in its guide "Retrieve Meeting Details and Subscribe to Events". Pattern 2 there is server-side WebSockets (WS), and the guide gives its use as low-latency events with no exposed endpoint. Both of Kenji's conditions appear in that description, whereas the webhook pattern requires him to provide an endpoint URL. The plugin skills for Pattern 2 are `zoom-rest-api` → `zoom-websockets`. One limit applies: WebSocket subscriptions are account-level and are configured at app creation time in the Zoom Marketplace portal, so his handler receives events for all meetings in the account and filters them by meeting ID.